Three weeks into planning an ocean crossing, a sailor's chat with a passage-planning assistant suddenly forgot everything. The app shortens long chats by swapping old messages for a summary, and it had swapped them for nothing.

The app uses compaction on the Claude API, in which a call writes a summary of the conversation. Safeguards apply to that call and can decline it. The response then has a `stop_reason` of `refusal` and no summary. With threshold compaction, it includes a `compaction` block whose `content` is `null`.

No fallback runs for a declined summary, so another model won't supply one automatically. The original messages are all that remains, and the app has to keep them. It should replace history only after confirming that `stop_reason` isn't `refusal` and, under threshold compaction, that the block's `content` isn't `null`.